Letting Claude reach a host such as `status.example.com` in Claude Tag takes an allow entry, a domain rule stored in a Bundle. With only hosts given, access covers port 443 and the methods `GET`, `HEAD`, and `OPTIONS`. In Python, pass the Bundle's `capp_` ID, the hosts, and the `allow` action to `domains.create`. Claude Enterprise organizations are the only ones with access to this beta Claude Tag API.

```python
client = anthropic.Anthropic()

entry = client.beta.organization.claude_tag.bundles.domains.create(
    "capp_011CZkZjLP1cWxj5EtMmdgbq",
    match={"hosts": ["status.example.com"]},
    action={"type": "allow"},
)
```